**Bucket or directory: choosing a file store for self-hosted Claude Managed Agents**

A self-hosted Claude Managed Agents server keeps its Files API, which is in preview, turned off until the operator supplies a file store. The store holds the contents of each file, and it is either a bucket or, for servers on one host, a directory. Three questions help with the choice.

*Is the store likely to change later?* The decision sticks, because each file remains in the store that first received it. Switching to a new store leaves the older files behind, so the earlier store has to be kept.

*What happens to older files after a switch?* Here the two options differ:

| Earlier store | Older files after the switch |
|---|---|
| Bucket | Still readable, provided that the server has access to that bucket |
| Directory | Return a `500` error until the server is changed back to that directory |

A team that expects to move stores and still needs its older files is therefore better served by starting with a bucket.

*Does the server run on Docker Compose?* If so, a bucket brings one extra task: the server must be passed a credential for that bucket. Relying on the host's cloud role is unsafe, since code in an agent's session could take that role and reach every file.

Some duties apply to either option. A database backup doesn't include file contents and the server doesn't encrypt them, so the operator backs up and encrypts the store. Only this one deployment should have access to it, because a server that runs on a copy of the database, such as a staging server, can delete the files.